**The first message in each session feels slow. Can I get Claude to process my prompt before the user hits send?**

Yes, by pre-warming the prompt cache, which Anthropic suggests for reducing latency. Send a request that has an explicit cache breakpoint and this setting:

```
max_tokens: 0
```

Claude processes the prompt and writes it to the cache without generating anything. The prompt cache holds the internal state Claude builds from a prompt, so a later request with the same prefix reads it back instead of recomputing it. If you run the pre-warming request at session start, for example while a user is typing, the first real request hits a warm cache.